Someone whose civil case is already under way, and who has no attorney, faces the question of what comes next. The Courtroom5 plugin for Claude includes a tool for that stage: its marketplace listing says it provides next-step guidance for users mid-litigation. Of Courtroom5's three jurisdiction-aware tools, the one with this role is `next_step_guidance`.